# Comparison: which sessions see a personal skill

A personal skill is a `SKILL.md` folder saved under `~/.claude/skills/` on your machine. It is available across your local Claude Code projects, but not every kind of session reads that folder.

| Session type | Reads `~/.claude/skills/`? |
| :- | :- |
| Desktop scheduled task | Yes, because it runs locally on your machine |
| Cloud session | No |
| Cloud scheduled task | No |
| Cowork session | No |

The two kinds of scheduled task are easy to confuse. The Desktop kind picks up your home-directory skills, and the cloud kind follows the rule for cloud sessions.

## Where Cowork gets its skills

Cowork draws on your claude.ai account. Interactive and scheduled Cowork sessions alike load the skills that are enabled for the account, and the sync takes place when the session starts. The page for managing them is claude.ai/customize/skills/yours.

## Reaching the sessions marked "No"

Enabling a personal skill for your claude.ai account covers Cowork sessions, cloud sessions and cloud threads in a project. The exception is self-hosting: some sessions in a self-hosted environment don't load account skills.

Consider a `weekly-report` skill kept only in `~/.claude/skills/weekly-report/`. A Desktop scheduled task can use it as it stands. A scheduled Cowork session can't until the skill is enabled for the claude.ai account, after which sessions receive it through the sync at session start.